A technical writer inherits the tests for a Claude Code plugin that checks style guides. She opens one test folder, finds several files, and needs to know which to edit for a new prompt and a stricter rubric.

The folder is a case for `claude plugin eval` (Claude Code v2.1.269 or later), which scores plugins against such cases:

```text
evals/<case>/
├── prompt.md
├── case.yaml
├── graders/
│   └── <name>.md
└── mocks/
```

`prompt.md` holds case and run fields in frontmatter and the prompt in its body. The optional `case.yaml` holds `context.*` fields, or the whole case in one file. Each file in `graders/` is one grader, with type and options in frontmatter and the rubric in the body. The optional `mocks/` holds mocks for this case only. Fixtures, scripts, and transcripts that `case.yaml` references sit alongside.

She edits two bodies: `prompt.md` and the grader file.